`--plugin-dir` loads a mod's directory into Claude Code for one session, which is how you try one of Anthropic's sample mods. A mod is a plugin made of JavaScript or TypeScript event handlers. First clone the `claude-code-playground` repository, where the samples sit in `claude-code/mods`, and then load the directory of the mod you want with `--plugin-dir`. The sample runs with your permissions once it loads.